**Q: I'm new to the Anthropic Terraform provider. My API key already belongs to an organization, so why must I supply an organization ID, and where do I get it?**

On the Claude API, `organization_id` is required in every provider block; the cloud platforms use other arguments. It works as a pin. Before any plan or apply, the provider verifies that its credentials belong to that organization, and it halts on a mismatch:

```text
the configured credentials belong to organization 11111111-..., but the
provider is pinned to organization_id = 00000000-...; refusing to plan or
apply. Use credentials for that organization or update organization_id
```

You can copy the ID from the Organization settings page in the Claude Console, or run `ant auth status` and read it from the output.